Low, medium, high and max are effort levels that a C# request to Claude can specify, through `Effort.Low`, `Effort.Medium`, `Effort.High` and `Effort.Max`. The chosen level does not go beside `Model` and `MaxTokens`, because the SDK defines no effort property at the top level of the request. It goes one layer down, inside `OutputConfig`.

```csharp
var parameters = new MessageCreateParams {
    Model = "claude-opus-5-6",
    MaxTokens = 16000,
    OutputConfig = new OutputConfig { Effort = Effort.High },
    Messages = [new UserMessageParam { Content = "Hello" }],
};
```